**Q:** I added my Claude Science desktop app projects to Claude, and some output from my cluster jobs is missing. I definitely saw those files back when the jobs finished. Did the upload break?

**A:** One known cause has nothing to do with the upload. The standalone Claude Science app clears files that Claude made but didn't save as artifacts or into your own folders, and some results of remote jobs fall into that group. Those files don't come over when you add your work to Claude at claude.ai/move-claude-science.

Check the machine where the jobs ran. Results that stayed on your cluster or server can still be copied from there.